**`BetaDreamStatus`**

`BetaDreamStatus` says where a dream is in its lifecycle in the Claude API's beta Dreams feature, where a dream is an asynchronous job that reorganizes a memory store using past sessions. The value is one of `pending`, `running`, `completed`, `failed`, or `canceled`. The last three are final: after a dream takes on `completed`, `failed`, or `canceled`, its status doesn't change again.